A `compliance_local_session` object describes one local session returned by the Claude Compliance API's `GET /v1/compliance/apps/sessions/local`. The example response shows eight fields, with `user` nested as an object:

```json
{
  "type": "compliance_local_session",
  "id": "clls_eyJ2IjoxLCJvIjoiOWEx…",
  "organization_uuid": "9a1e0000-0000-0000-0000-000000000000",
  "workspace_id": "wrkspc_01SvYKoWVRVHoEbwESNvzYdR",
  "user": {
    "id": "user_01GpKpLmNoPqRsTuVwXyZaBc",
    "email_address": "engineer@example.com"
  },
  "product_surface": "cowork",
  "created_at": "2026-07-09T14:02:11Z",
  "updated_at": "2026-07-09T15:47:33Z"
}
```

The object's full definition also has `tags` and `truncated`, which this example omits.